Getting a new plugin into a running session takes fewer steps from Claude Code 2.1.339, because sessions that are already open pick it up themselves, with no question and no `/reload-plugins`. Editing became stricter in one case: in accept edits mode and default mode, Claude Code asks before changing a plugin that was loaded from a local marketplace folder. For an immediate user-scope install that skips the details screen, type:

```
/plugin install <name>@<marketplace>
```